`/ip-legal:clearance`, the first-pass trademark skill in Anthropic's claude-for-legal repository, carries a rule headed "Do not supplement silently." Under it, any USPTO registration number Claude cites has to come from the search that was actually run. A mark that the user mentioned is described as having come from the user. Claude is told never to invent a registration and never to fill in a detail the record does not support. When a search returns no first-use date, the required wording is "first-use date not available from search result," with no guess in its place.